Maggie Williams, a software engineer at the sales outreach platform Clay, said that integrating Claude into Clay's product suite was straightforward. In Anthropic's case study, which features Claude 3 Haiku, she said of Claude generally: "Claude's creative ability and speed outperform a lot of the other models we're looking at." Williams also found Anthropic's error messaging helpful when debugging Claude during the implementation.